# How to list federation issuers with the Anthropic Terraform provider

The Anthropic Terraform provider, which is in public beta, includes a data source named `anthropic_federation_issuers`. It lists federation issuers and returns them in `items`, a read-only Attributes List. Each issuer entry describes a source of JSON Web Tokens (JWTs) used in token exchange.

**1. Declare the provider.** `anthropics/anthropic` is the only official source address, and `terraform init` installs the provider from the Terraform Registry.

**2. Add the data source.** Both of its arguments are optional. `include_archived` is a Boolean that defaults to false, so archived resources appear only when you set it to true. `max_items` is a Number that caps how many items are fetched; leaving it unset or setting it to 0 fetches all of them.

```hcl
terraform {
  required_providers {
    anthropic = {
      source = "anthropics/anthropic"
    }
  }
}

data "anthropic_federation_issuers" "all" {
  include_archived = true
}

output "issuer_urls" {
  value = { for i in data.anthropic_federation_issuers.all.items : i.id => i.issuer_url }
}
```

**3. Identify each issuer.** `id` is the issuer's tagged ID, and `name` is a slug identifier chosen by an admin. `issuer_url` holds the `iss` claim value, which incoming JWTs must match exactly.

**4. Check for archived entries.** The configuration above includes archived issuers, so read `archived_at`. When it is set, every rule that references the issuer rejects token exchange.

**5. Read the history.** `created_at` and `updated_at` record when the issuer was created and last updated. The attributes `created_by_actor_id`, `updated_by_actor_id` and `archived_by_actor_id` give the tagged ID of the actor behind each action, with a `user_` or `svac_` prefix.